Hotel housekeeping supervisors type things like "which of rooms 201, 204 and 310 are ready?" into a staff app. Its developer wants one Python loop that copes whether the model asks for one room lookup or several in the same reply.

The parallel-call form of the agentic loop on the Claude Messages API covers both. On each pass it starts an empty list, adds one `tool_result` per `tool_use` block, appends Claude's turn and then the collected results, and sends the history again. `run_tool` is the app's dispatcher, and `response` begins as the first reply.

```python
while response.stop_reason == "tool_use":
    tool_results = []
    for block in response.content:
        if block.type == "tool_use":
            tool_results.append({
                "type": "tool_result",
                "tool_use_id": block.id,
                "content": json.dumps(run_tool(block.name, block.input)),
            })

    messages.append({"role": "assistant", "content": response.content})
    messages.append({"role": "user", "content": tool_results})

    response = client.messages.create(
        model="claude-opus-5-6",
        max_tokens=1024,
        tools=tools,
        messages=messages,
    )
```